**Why waiting helps one kind of session and not the other**

A fintech team shares one retry loop across all its transcript downloads: on any 404, wait and try again. Some cloud sessions eventually succeed, while sessions from employees' laptops loop forever on `Local session not found.`

The Compliance API treats the two kinds differently. Remote sessions run in the cloud and can have the `status` `pending`. A pending remote session has no transcript yet, so it returns 404 until it starts. Local sessions run on users' machines and have no provisioning (`pending`) state, so `Local session not found.` has no transient form.

The team should split the loop. Retry a remote session after it leaves `pending`. For the local message, check `GET /v1/compliance/apps/sessions/local` and remove an unlisted ID. A separate message, `Local sessions are not available.`, can be temporary.